**`clientId` in `inferenceGatewayOidc`**

`clientId` is the required string attribute of the `inferenceGatewayOidc` object in Claude Desktop on 3P. It holds the OAuth client ID of the desktop app registration at your identity provider, which is a public client using PKCE. You must also register the redirect URI given under `inferenceGatewayOidcAuthFlow`. For the `browser` flow, that is `http://127.0.0.1:<port>/callback` (for Entra, `http://127.0.0.1/callback`). The parent key is deprecated but keeps working.

```json
"inferenceGatewayOidc": {
  "clientId": "<oauth-client-id>",
  "issuer": "<https-issuer-url>"
}
```